**Four edits to `auth.issuers` that look harmless**

A self-hosted Claude Managed Agents server lists its OpenID Connect (OIDC) identity providers under `auth.issuers` in the settings file. Each of these changes, to an issuer entry or around it, has a consequence that is easy to miss.

**Renaming the issuer.** Changing `name: okta` to `name: corporate-sso` seems cosmetic, since the name shows up in logs beside `auth=oidc` and `sub=`. The server also records it as part of each resource's creator. Once people have created resources, leave it alone.

**Adding a fallback or a wildcard for a shared provider.** Some providers, Google and GitHub Actions among them, have one `issuer_url` for all customers, and your `roles` entries are then the sole defense against outsiders. Such an entry must have no `default_role`. Its `roles` list holds only the values of your `groups_claim` claim that your own callers hold, each quoted as a `group`, with neither `*` nor `?`.

**Switching to your own authorization service and keeping the old list.** When that service replaces the built-in roles, `roles` goes unread. A carefully narrowed list in a shared provider's entry no longer filters anyone, and refusing outsiders becomes the service's duty.

**Copying another provider's group mapping to Microsoft Entra ID.** The mapping can work for most people and fail for those in many groups, because Entra ID omits the `groups` claim from their tokens and they match no `roles` entry. One remedy is configuring Entra ID to emit only the groups assigned to the application. The other is assigning app roles to people in Entra ID and telling the server to read them in place of groups:

```yaml
groups_claim: roles
```